**Q: I'm about to submit my first Zoom App to the Zoom Marketplace. Which security areas do I have to get right before it can be approved?**

Zoom Apps must meet security requirements to get Marketplace approval. The Zoom Apps SDK security guide, part of the partner-built Zoom plugin for Claude in Anthropic's `anthropics/knowledge-work-plugins` GitHub repository, organizes those requirements around four areas. The first is the set of required HTTP headers on your responses. The second is Content Security Policy (CSP) configuration, which decides whether Zoom may embed your app. Cookie security comes third, and token storage, meaning where you keep OAuth tokens, is the fourth. The guide lives at `partner-built/zoom-plugin/skills/zoom-apps-sdk/concepts/security.md` and points to Zoom's own documentation at https://developers.zoom.us/docs/zoom-apps/security/.